Ramp Router is a product listed in the Claude Marketplace under the category of AI router, and the listing marks it as powered by Claude. Its stated purpose is to help businesses build with leading AI models through one endpoint. A business integrates with that single endpoint, and Ramp Router routes the business's requests to the supported models behind it.